A network engineer at a logistics company is rolling out the Claude Desktop app to developers who sit behind an outbound firewall that blocks everything by default. She needs to know what to open before the pilot starts. Claude Desktop loads both its application code and user content from Anthropic CDN hosts, so the firewall has to allow this list:

```text
anthropic.com
*.anthropic.com
claude.ai
*.claude.ai
claude.com
*.claude.com
claude.app
*.claude.app
*.claudeusercontent.com
*.claudemcpcontent.com
```

A shorter-on-wildcards alternative exists for teams that prefer named hosts. Whichever Anthropic list she picks, she also allows three third-party entries that handle browser checks: `hcaptcha.com`, `*.hcaptcha.com`, and `challenges.cloudflare.com`. The standalone Claude Code CLI has its own set of required domains, which this list for the desktop app doesn't describe.